**Q: If I set `discover: true` on a connector for Claude for Word, does the add-in contact my MCP server as soon as it opens? Do users have to click something every time?**

Not at first, and not every time. In the Claude Office add-ins (Excel, PowerPoint, Word, Outlook) on a third-party platform, an `mcp_servers` entry with `discover: true` appears in the "Connectors" menu with a "Connect" button, and the add-in sends the server nothing until the user selects it. After the user signs in with OAuth, every request carries `Authorization: Bearer` with that user's token, together with any `headers` you set in the entry. As long as the add-in holds the token, it connects each time it loads.